The advisor tool was Clara Park's answer when Anthropic, in its Delight.ai case study, asked which recent Claude Platform capability had impressed her. In the tool, a faster, cheaper model does the work and consults Opus when something is too complex. Park, a Sendbird software engineer, said: "That was exactly what we were trying to build ourselves." She reasoned that lighter tasks do not need Opus on every turn, that genuinely complex queries do need its reasoning power, and that her team wanted a system able to tell the difference automatically.